**Q: I'm new to the Claude Agent SDK and building a little "running jobs" sidebar in TypeScript. Does anything fire when the list of background work changes?**

The message you want is `SDKBackgroundTasksChangedMessage`, identified by `type: "system"` and `subtype: "background_tasks_changed"`. The TypeScript Agent SDK emits it whenever the set of live background tasks changes. These events trigger it:

- A task starts, completes, or is killed.
- A foreground agent is moved to the background.
- A task's `description`, `ambient`, or `parent_task_id` field changes.

Here `ambient` marks tasks that aren't part of the session's work, and `parent_task_id` is the `task_id` of the subagent that launched the task. The message requires Claude Code v2.1.203 or later. The SDK version tracks its bundled Claude Code version, so use Agent SDK v0.3.203 or later.